An agent running in Anthropic's claude-quickstarts self-hosted Docker demo finds `rg`, `git`, `curl` and `jq` in its container, on a `debian:12-slim` base; anything further that an agent requires is for the user to add. The image also carries the `ant` CLI, whose version is fixed through `ARG ANT_VERSION` and whose build matches the image's architecture. Containers start with `ENTRYPOINT ant beta:worker run`. All of this is declared in the demo's `Dockerfile`.